The container image on Hannah's fleet hasn't been rebuilt in a while. A researcher in her lab complains that a session failed over a deleted branch, yet the branch is plainly on the git host under the exact name in the message.

Hannah runs Claude Code self-hosted environments, in public beta on Team and Enterprise plans, where runners inside the lab's network execute cloud sessions. On an old runner, the message may be misleading. Before Claude Code v2.1.301, the runner also reported other failures with `couldn't find remote ref` in their error output as a deleted branch. She checks the installed version:

```bash
claude --version
```

If the branch exists and the runner is older than v2.1.301, she upgrades it so that a different failure shows its own error. Once it is upgraded, the researcher sends the session a new message or starts a new session from a pushed branch.